**Timeline of a plan step in the math-proof siege skill**

`/math-proof:siege` works on a mathematics problem in rounds, each planned by a judge sub-agent following the skill's plan brief. The early part of the step for round r runs as follows, with DIR standing for the run directory.

**On arrival.** The judge is pointed to `DIR/problem.md`, its own running notes in `DIR/notes.md`, and `DIR/index.md`. In round 1 there is no `DIR/summary.md` and there are no previous results, and `DIR/ledger.md` stays absent or empty until a claim is recorded. In later rounds the judge also has the prior summary, the `round{r-1}_q*.answer.md` files that the index lists as "answered", and `extra_q*.answer.md` files if any exist.

**Screening (round 2 and later).** While reading the previous round's files, the judge checks that each genuinely attempts its query. A refusal, an empty or near-empty file, off-topic text or work on another problem is marked DEGENERATE and ignored from then on. Quality is not assessed, so an answer that is wrong, weak or incomplete is still OK.

**Summary and aim.** The judge updates the running summary and closes it with a section on where to concentrate next. It may choose to sharpen the strongest partial result, close the most load-bearing open gap, verify something the attempt depends on, or drop a dead line for a fresh lens. Exploration through varied reformulations is typical early, and focused attempts with verification of key steps are typical later, but the judge chooses each round.

**Ledger lines.** Next comes `DIR/round{r}_ledger_block.md`, which contains only this round's new lines, one per line. Each takes the form "PROVED: one-sentence claim — locator", with REFUTED or OPEN in place of PROVED as needed, or "RETRACT 4: one-sentence reason entry 4 no longer stands". The locator is a result file stem such as `round2_q3`.